**Getting exactly one row per employee**

The seat-planning spreadsheet at an engineering firm matches each line of Claude usage to a person in the staff directory. Since a migration, the import fails on lines that match nobody, and one line has no identity at all.

The legacy Claude Enterprise `user_usage_report` and `user_cost_report` endpoints return one row per user. The beta Usage and Cost Analytics API groups by `actor`, the identity behind each request, and an actor is not always a person. Grouping alone also produces rows for non-user identities, plus an `actor: null` row for unattributed usage.

To reproduce the per-user output, combine the grouping with a filter: `group_by[]=actor&actor_types[]=user_actor`. In Python:

```python
client = anthropic.Anthropic()

rows = client.beta.organization.analytics.usage.list(
    starting_at="2026-09-01T00:00:00Z",
    ending_at="2026-10-01T00:00:00Z",
    actor_types=["user_actor"],
    group_by=["actor"],
    limit=100,
)
```

The same pair of parameters on the cost endpoint replaces `user_cost_report`.